During annual planning, a strategy analyst named Folasade is asked how large the government market is for her company's training services, who buys them, and which existing contracts will be competed again. Her manager wants the picture refreshed regularly.

These questions fit govtribe-market-intelligence, a skill in the GovTribe plugin for Claude. It is for GovCon (government contracting) market sizing, buyer or vendor analysis, forecasts, recompetes or recurring intelligence. Folasade's question about size is market sizing, her question about who buys is buyer analysis, the contracts to be competed again are recompetes, and the regular refresh is recurring intelligence.

Two kinds of work are ruled out. The skill's description says, "Do not use for pursuit-specific capture or proposal drafting." Once Folasade's company singles out an opportunity and weighs a bid, govtribe-capture-workflows is the plugin's skill for that pursuit decision, and govtribe-proposal-workflows handles draft responses.